# The Five Zoom Products That Support RTMS

RTMS is a Zoom stream that an application joins over WebSocket after a webhook event reports that the stream is ready. According to the RTMS webhooks reference in the partner-built Zoom plugin, part of the anthropics/knowledge-work-plugins repository, five products support it: Zoom Meetings, Zoom Webinars, Zoom Video SDK, Zoom Contact Center and Zoom Phone. Each product is described by a start event, a stop event, a payload ID (the field that identifies what is streamed) and the type of app required. The products differ on these points, yet once a connection is made the WebSocket protocol is identical across all of them.

Event names do not always predict the payload ID. Zoom Webinars begins a stream with `webinar.rtms_started` and ends it with `webinar.rtms_stopped`, runs on a General App, and identifies the webinar with `meeting_uuid` rather than `webinar_uuid`. Zoom Video SDK names its events after sessions, `session.rtms_started` and `session.rtms_stopped`, and its identifier follows suit as `session_id`. It needs its own app type, the Video SDK App.

Two products are described in less detail. Zoom Contact Center's start and stop events are given only as the pattern `contactcenter.rtms_*`, and the product calls for a Contact Center App. Zoom Phone's events follow the pattern `phone.rtms_*` and use a General App. For the payload IDs of both, the plugin's reference names no field and directs readers to Zoom's docs.